**What's on the HTML page that business-pulse renders?**

The business-pulse skill in Anthropic's small-business plugin lays out its HTML pulse page in five kinds of element. The #1 Priority has its own panel at the top. Cash balance, MTD (month-to-date) revenue and weighted pipeline appear as stat tiles, with their deltas as context lines. Each section's green, yellow or red status becomes a status pill: good, warn or critical. Watch-list risks form a table whose amount columns use tabular-nums. Any connectors that were unavailable are gathered into one quiet appendix line.